**How to Fill In the `.env` File for a Zoom WebSockets Integration**

These steps follow the websockets skill of the partner-built Zoom plugin for Claude, found in the GitHub repository anthropics/knowledge-work-plugins. The skill defines four standard `.env` keys, shown here with empty values:

```
ZOOM_CLIENT_ID=
ZOOM_CLIENT_SECRET=
ZOOM_ACCOUNT_ID=
ZOOM_SUBSCRIPTION_ID=
```

1. Open Zoom Marketplace, go to the OAuth app, and open App Credentials. Copy the value for `ZOOM_CLIENT_ID`, which identifies the OAuth app for WebSocket subscriptions. The skill marks this key as required.

2. From the same App Credentials location, copy the value for `ZOOM_CLIENT_SECRET`. This is the OAuth app secret, and it is also required.

3. Leave `ZOOM_SUBSCRIPTION_ID` empty for now. The skill lists it as required only "After setup", and it cannot be copied from the Zoom Marketplace UI, because it does not come from there.

4. Call the subscription create API. The response returns the subscription identifier.

5. Have the app store that identifier as `ZOOM_SUBSCRIPTION_ID`. According to the skill, storing the value is the app's job after it calls the subscription API, and the persisted identifier is what is used to reconnect or resume the subscription.

The remaining key, `ZOOM_ACCOUNT_ID`, depends on the authentication mode: the skill requires it in Server-to-Server (S2S) OAuth mode. The order of the steps follows from where each value originates. The client ID and secret can be looked up in Zoom Marketplace, whereas the subscription identifier becomes available only in the API's response.